Once a security flaw has been found in one spot, the same flaw may live elsewhere in an application. To locate those variants, attendees of an Anthropic workshop convert the finding into a Semgrep rule and then watch Claude search the entire practice app and rank the results. The exercise is titled "Hunt the variants" and belongs to "Claude for Security Leaders, Level 2."